**Skipping the wait of up to a day**

An online bakery's order assistant has been sending Claude Platform requests for months. Its developer wants the shop's own encryption key to cover new data from a known starting point, and plans to attach the key, pause a few minutes and carry on.

A few minutes may not be enough. With customer-managed encryption keys (CMEK) on Claude Platform and Claude Platform on AWS, a key attached to a workspace already in use can take up to a day to take effect. Data written in the meantime stays under Anthropic's key.

Anthropic recommends a new workspace for this reason. A key attached before a workspace's first request takes effect with that request. The developer creates a workspace, attaches the key while it is still unused, and only then points the assistant's traffic at it.